**Q: Our Zoom Phone app adds people to the dial-by-name directory of one particular site. I assume the site endpoints have their own scopes, separate from the general directory ones?**

No, they share them. The granular scopes reference in the Zoom plugin for Claude (anthropics/knowledge-work-plugins) gives the Dial by Name Directory group only three scopes, each in an `:admin` and a `:master` form. `phone:read:directory` covers "List users in directory" and "List users in a directory by site". `phone:write:directory` covers "Add users to a directory" and "Add users to a directory of a site". `phone:delete:directory` covers both delete endpoints in the same way. Your app's site-level add call therefore takes `phone:write:directory:admin` or `phone:write:directory:master`.